# Help desk replies: membership tickets for a Claude Enterprise organization

An internal tool handles membership requests through the Admin API with an Enterprise Admin API key. These are model replies to four common tickets.

**"Please make Priya both `managed` and `membership_admin`."**
A member has one organization role only. The choices are `user` (standard member), `managed` (permissions come from the custom roles on the member's groups), `membership_admin` (manages the organization's members), `owner` (an organization owner) and `primary_owner`, which belongs to exactly one person. If Priya should be `membership_admin`, that is set in claude.ai organization settings.

**"The tool invites people as `user` but cannot invite them as `managed`."**
Check the key's scopes. `write:members` covers invites and role updates, but assigning `managed` needs `write:rbac_groups` as well, because that role takes its permissions from group-attached custom roles.

**"I chose the wrong role on Tomas's invite."**
Look at the invite's status. While it is `pending`, withdraw it and create a replacement with the right role, which sends a fresh invitation email. An `accepted` invite cannot be withdrawn: Tomas is already a member, and his role can be updated to `user` or `managed` unless the identity provider manages roles. An `expired` invite has passed the `expires_at` time that the server assigned and cannot be withdrawn either.

**"The invite failed with a 400. Can the tool just add a seat?"**
It cannot. When the plan has a finite pool of purchased seats and none is free, invite creation fails with a 400 error and no purchase is made. A seat has to be available before the request can succeed.